**We have a huge monorepo and already maintain our own file index. I was told the `@` file picker in Claude Code can't be swapped out. Really?**

It can be replaced. The `fileSuggestion` setting tells Claude Code to run a command of yours and use it as the provider of `@` file path autocomplete. Leave the key unset and you get the built-in file suggestion, which relies on fast filesystem traversal. A large monorepo may do better with project-specific indexing, and a pre-built file index like yours is an example of that.

```json
{
  "fileSuggestion": {
    "type": "command",
    "command": "~/.claude/file-suggestion.sh"
  }
}
```

One exception applies: under the status line and file suggestion gates, Claude Code turns the command off or runs only a managed value, skipping yours with no warning.